HTTP 400 is what a warehouse robotics vendor's hourly job now gets when it asks Anthropic for flagged cases. Each run sends a fresh "since" time together with the paging token left over from the hour before.

That pairing is the cause. In the Safety Cases API, a beta part of the Compliance API, a `next_page` value is valid only within the one list result that produced it. If the filters or the order differ, the API refuses it with a 400 error, and a new `updated_at[gte]` time is a different filter.

The job should use `next_page` only inside a run, sending it as `page` with unchanged filters and order until it comes back `null`, and then discard it. What carries over between runs is the largest `updated_at` read, sent as `updated_at[gte]` on a request that starts a new list.